Hana recruits nurses for a staffing agency. Her week consists of writing up conversations with candidates and chasing the to-do items that come out of them. She keeps both in Attio, a CRM (customer relationship management system), and asks which of these chores she could handle from Claude.

The Attio integration for Claude has tools for both, all named in its Claude marketplace listing. Four are for notes: create-note, get-note-body, search-notes-by-metadata and semantic-search-notes. Three are for tasks: create-task, update-task and list-tasks.

So notes have one creation tool, one retrieval tool and two search tools, while tasks can be created, updated and listed. According to the listing, users can log notes from calls and meetings and create follow-up tasks with deadlines. Hana gets these seven tools by selecting "Add to Claude" on the Attio listing.